A team lead, Sofia, has a rule that blocks requests whose `X-Env` header equals `production`. A colleague proposes masking that header in Anthropic's request check to share less detail, and she asks whether the block will survive.

It won't. Her rule lives in a Claude Tag bundle, and when the self-hosted Agent Proxy redacts a value, Anthropic's check sees `redacted-by-agent-proxy` in its place. A rule that blocks requests by comparing the redacted value stops matching, so it no longer blocks them. The host meanwhile still receives the real header.

Sofia should leave `X-Env` out of `SELF_HOSTED_AGENT_PROXY_REDACT_HEADERS`. The same holds for query parameters in `SELF_HOSTED_AGENT_PROXY_REDACT_QUERY_KEYS`. Before anyone redacts a value, they should read the rules in the Claude Tag bundles and avoid redacting any value that those rules compare.